# From prototype to service: carrying a Bedrock bearer token into Go

A product team in a large company wants Claude on Amazon Bedrock but doesn't administer the AWS account. Bearer tokens fit that case: they stand in for AWS credentials, so the team gets access without managing credentials, IAM roles or account-level permissions.

**The prototype.** In Anthropic's TypeScript and Python SDKs, the token occupies the API key option of `AnthropicBedrock`.

```typescript
import AnthropicBedrock from "@anthropic-ai/bedrock-sdk";

const client = new AnthropicBedrock({
  apiKey: "your-bearer-token",
  awsRegion: "us-west-2"
});

const message = await client.messages.create({
  model: "us.anthropic.claude-opus-4-6-v1",
  max_tokens: 1024,
  messages: [{ role: "user", content: "Hello!" }]
});
```

A Python notebook would build the client as `AnthropicBedrock(api_key="your-bearer-token", aws_region="us-west-2")` and also call `client.messages.create`.

**The service.** The Go version sets the token on an AWS config, so it adds an AWS package to the two Anthropic imports:

```go
import (
	"context"
	"fmt"

	"github.com/anthropics/anthropic-sdk-go"
	"github.com/anthropics/anthropic-sdk-go/bedrock"
	"github.com/aws/aws-sdk-go-v2/aws"
)
```

The client is `anthropic.NewClient(bedrock.WithConfig(cfg))`, where `cfg` is `aws.Config{Region: "us-west-2", BearerAuthTokenProvider: bedrock.NewStaticBearerTokenProvider("your-bearer-token")}`. The request is `client.Messages.New(context.TODO(), anthropic.MessageNewParams{...})`, with `Model: "us.anthropic.claude-opus-4-6-v1"`, `MaxTokens: 1024` and `Messages: []anthropic.MessageParam{anthropic.NewUserMessage(anthropic.NewTextBlock("Hello!"))}`. After checking the returned error, print `message.Content[0].Text`.

**The version pin.** All three clients call Claude Opus 4.6 on the `bedrock-runtime` endpoint. Models numbered 4.6 or lower don't support API version `2026-10-21`, the latest SDK's default, and can return a 400 error. Install the last major version before it, such as `npm install @anthropic-ai/bedrock-sdk@0` for TypeScript.